Lena is retiring an old option in the Anthropic TypeScript SDK. Her change also adjusts a type in a way that alters nothing at runtime, and she wonders whether that part deserves a mention at all.

CLAUDE.md, the contributor guide for anthropic-sdk-typescript, covers both halves. Deprecating a name or an option means marking it `@deprecated` in its doc comment, and a deprecated option logs a deprecation message when it's passed. The repository has an instance of a deprecated name: `toolUseBlock` is kept as a `@deprecated` alias for `toolUse`.

The type adjustment matters too. A change that only `tsc`, the TypeScript compiler, notices doesn't break a running program, but it can fail a user's build. The guide says to avoid such a change where possible and to call it out in the PR where it can't be avoided.